A translation agency gave each client project its own collection of agent notes. The developer's spreadsheet says forty were created, yet the inventory script prints only twenty-six. The missing ones all belong to finished projects that were frozen.

In Claude Managed Agents, each collection is a memory store (beta), and freezing one means archiving it. Listing a workspace's stores skips archived ones by default. Setting `include_archived` to `true` brings them into the results. In Python:

```python
for memory_store in client.beta.memory_stores.list(include_archived=True):
    print(memory_store.id, memory_store.name, memory_store.archived_at)
```

Java and PHP spell the parameter `includeArchived`, while C# and Go use `IncludeArchived`. Appearing in the list doesn't revive a store. An archived store stays read-only, can't be attached to new sessions and can't be unarchived.